Sommeliers consult a wine-pairing tool between tables, and each request carries a 100,000-token cellar list. The developer is working out on paper whether rereading that list every few minutes could ever be economical.

On Claude Fable 5.1 it often was. The model's launch prices per million tokens were $10 USD input, $50 USD output, $12.50 USD for a 5-minute cache write, $20 USD for a 1-hour write, and $0.25 USD for a cache read. The read price is 0.025x input on this model, and other models differ. One cached read of the cellar list costs $0.025 USD, while writing it for 1 hour costs $0.75 USD more than writing it for 5 minutes.

In Anthropic's measurements, keep-alive requests (`max_tokens: 0` on the unchanged prefix) therefore cost less than the 1-hour premium. The exception was 45-minute pauses, where the keep-alive requests added up to more.